/policy-lookup and /onboarding are two skills in Claude's Human Resources plugin; a skill is a saved set of instructions for one task. /policy-lookup finds company policies and explains them in plain language. /onboarding generates an onboarding checklist and a first-week plan for a new hire. Both become usable in any chat once the plugin has been added, by typing the slash and the name.